A bedtime story app makes two kinds of Claude calls from C#: a quick one for the title and a streamed one for the story text. After switching both to return HTTP details, the developer began writing a JSON parser to recover the content.

No parser is needed. In the Anthropic C# SDK, a response fetched with the `WithRawResponse` prefix can still be deserialized, and the method depends on the type of call.

For a non-streaming call, `Deserialize()` gives a `Message`:

```csharp
var response = await client.WithRawResponse.Messages.Create(parameters);
Message deserialized = await response.Deserialize();
```

For a streaming call, `Enumerate()` gives an `IAsyncEnumerable` to loop over:

```csharp
var response = await client.WithRawResponse.Messages.CreateStreaming(parameters);
await foreach (var item in response.Enumerate())
{
    Console.WriteLine(item);
}
```

The title request uses the first form and the story request uses the second.